**I saw "Verified" on the Threads Insights - Automations.app listing. That means Anthropic built the plugin, right?**

No. Threads Insights - Automations.app is made by Automations.app. "Verified" is the plugin's developer tier in the Claude marketplace, and the listing defines it this way: "Verified plugins come from developers whose identity Anthropic has verified." The label therefore tells you that Anthropic has confirmed who the developer is, which in this case is Automations.app. If you are browsing the marketplace by category, this Threads analytics plugin is listed under two of them, Marketing and Websites.